/project-health is the command included in the UpHome Control plugin for Claude. It produces a weekly health report, and each report covers one UpHome project. The command sits beside the plugin's two other components, the Uphome Control connector and the "control" skill. UpHome Control is a read-only plugin for UpHome customers in the European Union, who use it to ask about what they manage in UpHome Admin.